**Blast Radius: force-push preview**

Blast Radius is a Claude Code mod that holds risky commands, including `git push --force`, and lists the remote commits the push would drop. That list is based on the last fetch of the remote branch. Without such a fetch, the mod can't list the dropped commits, and it says so. When the push names no remote, Blast Radius assumes `origin`.